The `messages` array is where Claude Fable 5.2's prefix check creates migration work, and only for applications that build that array themselves. The check returns a 400 error when thinking blocks come back after earlier content was edited. Such applications keep the history append-only, freeze `system` and `tools` for the session, and test for prefix check failures against `claude-fable-5-2` before production traffic switches. When Claude Code, claude.ai, Claude Managed Agents or the Claude Agent SDK manages the history, nothing changes.